**Q: Did Anthropic intend for a dataset uploaded through the Files API to be usable by the code execution tool? I assumed so but want to check.**

Your assumption matches what Anthropic said. On May 22, 2025, it stated that the Files API, which stores uploaded documents for repeated reference, would integrate with the code execution tool, which runs Python in a sandbox on the Anthropic API. It described this integration in the future tense. The integration would let Claude access and process uploaded files directly during code execution and produce files such as charts and graphs as part of its response. A developer could upload a dataset once and have Claude analyze it across multiple sessions without re-uploading.